An administrator tidying workspace settings at a podcast-editing startup changed which geographies are allowed. Soon afterward, an agent session that was drafting show notes began refusing new user text with status 400.

A session in Claude Managed Agents (beta, header `managed-agents-2026-04-01`) has an inference geography, and the workspace has to allow it. In a session with async tools, the API rejects a `user.message` event with a 400 when the workspace doesn't allow that geography. An answer that the application sends for a call might get the same error.

Allowing the geography again in the workspace is the fix. Until that happens, the team isn't locked out entirely: interrupting the agent still works, so they can halt the show-notes work while the administrator restores the setting.